A Claude Enterprise MCP tunnel carries tool calls from claude.ai to a private Model Context Protocol (MCP) server, and such a call can be interrupted. This matters for the people who write the server's tools. Any tool that runs for a long time should be built so that calling it again after an interruption is safe. The tunnel's limits for MCP servers cover interrupted calls.